**Q: Before I pitch this to leadership: what ends up in one of those reports Claude generates from Claude Code telemetry and Linear data?**

According to the Claude Code ROI guide in `anthropics/claude-code-monitoring-guide`, a report generated from its prompt template includes four kinds of content:

- Mermaid visualizations for tool usage, costs and productivity metrics
- Analysis of Linear tickets (KAS-10 through KAS-15 in the guide's sample)
- Actionable recommendations based on actual usage patterns
- Cost breakdowns and ROI calculations

One insight from the guide's sample shows the style of recommendation: the MultiEdit tool had a 92% acceptance rate but low usage, which the report flagged as an opportunity for training. The full sample is in the repository's `sample-report-output.md`.